**Removing a batch in the Claude API**

To remove a batch of Message creation requests in the Claude API, a client sends an HTTP `DELETE` to the batch's own path, substituting the batch's identifier for `{message_batch_id}`. Deletion has its own endpoint, separate from cancellation, which is instead a `POST` to `/v1/messages/batches/{message_batch_id}/cancel`. The removal operation goes by the name Delete a Message Batch.

```
DELETE /v1/messages/batches/{message_batch_id}
```